**Where the Claude client class lives in C#**

A beekeeper who codes on weekends wants her hive-inspection log to turn rough notes into tidy entries with Claude. She has imported the namespace that holds the request classes, and those resolve, but she cannot find the object that actually talks to the Claude API.

That object is `AnthropicClient`, the client class of the official Anthropic SDK for C#. It sits in the root namespace, `Anthropic`, together with the SDK's top-level options. The namespace she imported, `Anthropic.Models.Messages`, holds non-beta request and response types such as `MessageCreateParams`, so the client needs its own line:

```csharp
using Anthropic;                  // AnthropicClient, top-level options
using Anthropic.Models.Messages;  // non-beta request/response types
```

With both lines in place, her file can name the client and the types that `client.Messages.*` calls accept.